Diego fixed a date-parsing bug in the scheduling add-on that his construction firm distributes for Claude Desktop. His plan is to give the fixed build a new name, post it separately, and message forty site managers to reinstall.

Claude Team and Enterprise organizations have an update path for an uploaded desktop extension, which is a local MCP server packaged as an `.mcpb` file. Diego should keep the same `name` in `manifest.json` and set a higher `version`. Then whoever manages uploads opens **Organization settings > Connectors**, opens the three-dot menu on the extension's row, selects **Upload new version**, and chooses the file. For members who installed the extension from the directory, Claude Desktop downloads the update and asks whether they want it when they next open the app, so each site manager gets a prompt to accept the fix.